**I planned to detect progress updates by checking `status` on the `tool_result`. Will that work in my Claude async tool loop?**

It won't. A call's first running result and a progress update have the same `status`, so your helper that adds results to `messages` needs another way to tell them apart.

Anthropic's example loop for the Messages API sends no progress updates, and adding them takes two changes. The code that waits for and collects results handles only calls that finish, so make it handle new output too. The results helper must then distinguish first running results from updates, following the rules titled "After a response that you leave out". Whenever the helper skips an update, keep that update's output and send no request.